A developer has spent days rewording the instructions that he gives an AI model, changing a phrase and rerunning tests by hand. He asks whether other engineering teams have found help with this tuning.

The engineers at Kodif, a customer support automation platform built on Claude in Amazon Bedrock, did. A prompt is the written instruction given to the model, and Anthropic's Kodif case study reports that these engineers particularly valued Claude's prompt improvement capabilities. Those capabilities help optimize and refine prompts automatically.

Kodif's engineering team also noted that Claude can recommend improvements to prompts, which they described as pushing quality to the next level. For the developer, this means that the model itself was a source of suggestions in Kodif's work. The Claude model that Kodif's CEO names in the case study is Claude 3.5 Sonnet.